**Worked example: one syntax error, six steps**

A developer has a broken loop in `primes.py` and uses the text editor tool, Claude Platform's Anthropic-defined tool for viewing and editing files, over the Messages API. A session follows this six-step pattern.

**Step 1.** The application sends a request that includes the tool and a prompt asking for the syntax error to be fixed.

**Step 2.** Claude asks to look at the file. The response carries a `tool_use` block:

```json
{
  "type": "tool_use",
  "id": "toolu_01A09q90qw90lq917835lq9",
  "name": "str_replace_based_edit_tool",
  "input": {
    "command": "view",
    "path": "primes.py"
  }
}
```

**Step 3.** The application pulls out the path and reads `primes.py`. Had the path named a directory, it would list the contents instead. The result goes back in a `tool_result` block inside a new `user` message.

**Step 4.** Claude may now request an edit. `insert` adds text at a specific line number, and `str_replace` exchanges old text for new. A missing colon calls for the second, with this `input`:

```json
{
  "command": "str_replace",
  "path": "primes.py",
  "old_str": "for num in range(2, limit + 1)",
  "new_str": "for num in range(2, limit + 1):"
}
```

**Step 5.** The application extracts the file path, the old text and the new text, replaces the text in the file, and reports the result to Claude.

**Step 6.** Claude gives a complete explanation of what it found and which changes it made.

Steps 1, 3 and 5 belong to the application, while steps 2, 4 and 6 come from Claude.